Every time Marcus runs the slash command he built for searching a large codebase, Claude Code stops to ask whether it may use a tool. He is a backend engineer who runs the command many times a day, and he wants fewer interruptions.

The setting he needs is `allowed-tools`, a field in the frontmatter, the settings block at the top of a skill's `SKILL.md` file. It lists pre-approved tools for that skill, which reduces permission prompts. The example-command skill in the example-plugin of Anthropic's anthropics/claude-plugins-official repository pre-approves four tools:

```yaml
allowed-tools: [Read, Glob, Grep, Bash]
```

The value is a bracketed list of tool names separated by commas. Marcus adds a line of this shape to his own skill's frontmatter and names the tools that his command uses. The pre-approval is described as being for that skill.